An agent built for a library's catalog system keeps misbehaving, and its developer can't tell whether her own code, the images she sends, or Claude is to blame.

Anthropic's computer use reference implementation, described in its May 13, 2026 best-practices guide, includes three side utilities worth trying before adding more logging:

- The trajectory viewer (`streamlit run viewer/app.py`) steps through a recorded run turn by turn.
- The tool debug panel (`uvicorn debug.server:app --reload`) exercises each tool individually.
- The localization playground (`uvicorn localize.server:app --reload --port 8001`) draws the model's predicted coordinates on an uploaded image.

Together they help determine whether the problem lies in the harness, the screenshots, or the model. None is required to build a working integration. Anthropic presents them as debugging aids for when the default loop of logging, re-running and reading transcripts isn't fast enough.